Auto-syncing changes during development of Anthropic's containerized browser automation example takes one extra Docker Compose flag, `--watch`, which enables file watching:

```bash
docker-compose up --build --watch
```

Without that flag, the command that brings the project up is:

```bash
docker-compose up --build
```

These are the two documented ways to run the Browser Automation Demo with Claude, which sits in the `browser-use-demo` directory of the `claude-quickstarts` GitHub repository.